**Q: If I hand a saved AI search answer to Automations.app's AI Search & SERP plugin, it just accepts what the answer says as true, right?**

No. The skill for that job is ai-answer-evidence-review, and the plugin's Claude marketplace listing says it audits a captured AI answer "without treating generated text as verified fact." The audit looks at three things: whether the claims in the answer line up with the sources that are visible, the citation status, and uncertainty. The skill is one of 12 independent skills in AI Search & SERP, where SERP means search engine results page.